**Q: We've only set up two of the connectors for the prior-auth-review-skill so far. A colleague says it won't run at all like that. True?**

Your colleague is right. At startup, the `prior-auth-review-skill` in anthropics/healthcare tells Claude to verify that three MCP connectors are configured: CMS Coverage for coverage policy lookup, ICD-10 for diagnosis code validation, and NPI for provider verification. If any of them is missing, the skill displays an error and exits. The message begins, "Missing required MCP connectors: [list missing connectors]. This skill requires all three healthcare MCP connectors to function." When all three are available, there is no confirmation message, and the skill proceeds silently to the next step.